**What are the numbers in `scores.tsv` averages of?**

*Using the lite report for a Claude eval hill-climbing run. I also thought this file came only from the full report.*

Both report builders produce it: `trajectory/scores.tsv` is derived by either the full or the lite builder, so the lite report gives you the file too. It sits in the loop's working directory, by default `.claude/hillclimb/<flow>/`. Each value is one case's mean on the primary metric, and there is one column per round. Following a case across the columns shows how its score moved as changes were applied. The file covers the primary metric only, while the complete grades for each case and rep are in each variant's `results.jsonl`.